Nothing removes an unsubstituted placeholder from a disabled part of an agent's outgoing request in Claude Managed Agents (beta); the opaque stand-in for the secret is delivered as written. Its arrival at an external service narrows the diagnosis to two possibilities. Either the destination host is missing from the hosts listed for the environment variable credential, or the header or body carrying the string is switched off for it. The host list is `allowed_hosts` under `networking`, and the switches are in `injection_location`.